When some resources in a Terraform configuration need a different Anthropic credential from the rest, three steps set it up in the Anthropic Terraform provider. First, log in to an `ant` CLI profile, for example with `ant auth login --profile research`. Next, add another provider block that names the profile and has an alias. Finally, put `provider = anthropic.research` on each resource that should use it. The extra block looks like this:

```terraform
provider "anthropic" {
  alias           = "research"
  organization_id = "00000000-0000-0000-0000-000000000000"
  profile         = "research" # ant auth login --profile research
}
```